**Claude API: which knob trades thoroughness against token use, and where does it go?**

That knob is the effort parameter. It adjusts the tradeoff between how thorough the work is and how efficiently tokens are spent. In the request, `effort` sits inside the `output_config` object:

```json
{
  "output_config": {"effort": "medium"}
}
```

Reach for it whenever an agent needs to shift along that tradeoff. Lower effort leans toward token efficiency, with fewer and more-consolidated tool calls, less preamble and terser confirmations. As for values, `medium` is often a favorable balance, and `max` suits work where correctness matters more than cost. Verify that the model you call supports effort before you set it.